Iterating on Anthropic's computer use demo without building a new image is possible only in the window before any browser session has compiled the Streamlit script. After a session has run, replaced files go unseen by Streamlit's file watcher. Within that window, the edited code can overwrite the baked version at `/home/computeruse/computer_use_demo/` in the `cu-verify` container. The `verify` skill in the claude-quickstarts repository does this with `docker cp`:

```sh
docker cp computer_use_demo/. cu-verify:/home/computeruse/computer_use_demo/
```